**Q: What should I log per run while trying Claude model and effort combos? Right now I save just the score and sort by it.**

Log per-case telemetry as well: realized thinking tokens, output tokens and tool rounds. Those three are the honest signals from a single eval run of one model × effort combination.

Stop sorting on single-run scores. One pass can move several points through sampling alone, so small gaps between combinations say little about which is better. Use the score from a single run as pass/fail evidence against your quality floor, the minimum score you'll accept, and nothing more. A spreadsheet with a pass/fail column plus the three telemetry columns reflects what one run can support.